**Is it worth maintaining a helper script in my Agent Skill, or should I just describe the steps?**

*Hi! Claude generates this code fine most days, and I'd rather not keep another file around.*

A pre-made utility script still pays off in an Agent Skill, even for code Claude could write itself. There are four advantages:

- **Reliability:** a pre-made script is more reliable than generated code.
- **Tokens:** the code doesn't need to be included in context.
- **Time:** no code generation is required.
- **Consistency:** each use of the Skill relies on the same script.

"Fine most days" is where the reliability and consistency benefits apply, since a bundled script replaces a fresh attempt at the code on each use.